**Why `org-plugins` servers survive in Claude Desktop on 3P**

The desktop app makes its own connection to MCP servers that come from plugins an organization places in a device's `org-plugins` directory. For that reason, in Claude Desktop on 3P, those servers remain usable in Code sessions and Cowork sessions on the user's machine, even when the app no longer hands its managed plugins to those sessions. The setting that causes the app to withhold plugins is Claude Code's managed key `disableSideloadFlags`, deployed to the device by MDM, OS-level policy or a managed settings file.